# Claude Design activity types in the Compliance API

The Compliance API endpoint `GET /v1/compliance/activities` lists activities for the authenticated tenant, and its optional `activity_types[]` query parameter narrows the list to chosen types. Claude Design projects have a family of types that start with `design_project_`.

**Lifecycle.** A project's existence is tracked by `design_project_created` and `design_project_deleted`. A metadata change appears as `design_project_updated`. When the working tree is rolled back to a previously saved version, so that the current files are replaced with that version's files, the feed records `design_project_version_restored`. Cowork sessions are filtered with their own type, `cowork_session_updated`.

**Access.** Link sharing and individual access are reported apart. `design_project_sharing_updated` covers who the project's link works for and what people who open it through the link may do. Grants to specific members use `design_project_member_added`, `design_project_member_removed` and `design_project_member_role_updated`.

**Publishing.** Two different actions contain the word "published." `design_project_published` applies to a template or design system that becomes discoverable by everyone in its organization, and `design_project_unpublished` marks its removal from the organization's shared gallery. By contrast, `design_project_artifact_published` means project content was published as a claude.ai artifact, which makes a snapshot of one of its files viewable outside the project's sharing settings.

**Reads.** `design_project_viewed` is retired, so reads of project content are no longer recorded. Older events can still appear for reads made while the type was active. In those events the actor is the reader, and the `surface` field names the kind of read: a project open, a full-content read, a single-file read, a saved-version read, or an export request.